**Case review: two leaks behind the Claude for Manufacturing outbound check**

Two documents produced by the Claude for Manufacturing plugin leave the plant: the customer quote and the supplier RFQ (request for quotation) package. According to the plugin's `secret-config.md`, each has leaked internal information, and in neither case was the leaked item a rate.

**Leak one, the customer quote.** A note inside the quote explained which margin rule had been applied and mentioned that a different rule existed for another customer, who was named. The check now rejects a sendable document containing any customer's name other than the addressee's. It also sorts assumptions by what they disclose. One that the recipient needs, such as "priced for delivery to your Fairview dock", remains in the quote. One that exposes pricing policy, such as "no customer was named, so the default margin applies", goes to the internal cost sheet. The estimator gets the same use from it there, and the customer learns nothing.

**Leak two, the supplier package.** The incumbent supplier's unit price and PO (purchase order) number went out in a package addressed to that supplier's competitors. The check now rejects any unit price, PO number or total taken from the plant's purchase-order history, since the price paid to the current source is the number a rival supplier most wants. A supplier package is also rejected for naming any other supplier or stating a target price.

**The shared control.** Every outbound document must sit between explicit delimiters with nothing internal inside. A quote opens with `=== CUSTOMER QUOTE — SENDABLE ===`, a supplier package opens with `=== SUPPLIER RFQ PACKAGE — SENDABLE ===`, and both close with `=== END ===`.